**Programs that `refuse` doesn't sandbox in Claude Desktop SSH sessions**

The `refuse` value of Claude Desktop's `sshHostSandboxUnavailable` key stops Code sessions over SSH on a host where the policy's sandbox can't start. It doesn't move every program into that sandbox. These run outside it regardless:

* MCP servers on the host
* hooks
* `!` commands
* the session's terminal, including commands that Claude runs there

The value also gives no protection against the SSH user, against settings in that user's account, or against settings in a repository.